The Claude sign-in of a user whose Claude Desktop 3P app is managed by the Enterprise Admin Console expires about once a month. The app then asks the user to sign in again at its next launch. An app that is already running keeps its current settings, and conversations continue. Until the user signs in again, however, the app doesn't download configuration changes or report usage analytics.